**I set `sshClientPath` and `sshTransport` under `HKCU` to test Git's SSH client with Claude Desktop, but the client never makes the connection. Is the registry ignored?**

The registry counts, but only the right part of it. For an OpenSSH client that isn't Microsoft's to connect Claude Desktop's SSH remote sessions on Windows, both values must come from machine policy (`HKLM\SOFTWARE\Policies\Claude`) or from the bootstrap server that machine policy names.

These origins don't count:

- `HKCU`
- a user's own configuration file
- an admin console organization that a user's own sign-in points the device to

Move `sshClientPath` and `sshTransport` (set to `system-openssh`) into machine policy. Having just one of the two there isn't enough.